# Questions About Meeting Access for the Zoom Linux Transcription Bot

These answers reflect the "Transcription Bot (Linux)" guide in the partner-built Zoom plugin for Claude, which builds its bot on the Zoom Meeting SDK for Linux.

**Is the bot hidden from the meeting?**
No. It joins as a visible participant, and the sample code sets its `userName` to "Transcription Bot". From that position it captures raw audio and streams it to a service such as AssemblyAI or Whisper, for either real-time or post-meeting transcription.

**How does the bot obtain its OBF token?**
The OBF token is the one used for joining external meetings. It comes from a POST request to the Zoom REST API, authorized with a bearer access token:

```bash
curl -X POST "https://api.zoom.us/v2/users/{userId}/token?type=obf&ttl=7200" \
  -H "Authorization: Bearer YOUR_ACCESS_TOKEN"
```

**Where does that token go, and what about camera and microphone settings?**
All three are join parameters. The token is assigned to `app_privilege_token`. Video is off since the bot doesn't need it, while audio is left on since transcription requires it:

```cpp
params.isVideoOff = true;   // Bot doesn't need video
params.isAudioOff = false;  // Need audio for transcription
params.app_privilege_token = obf_token;  // From Step 1
```

**Does joining the meeting give the bot access to raw audio?**
Raw recording has its own requirement. According to the guide, the bot needs host or co-host status, or a recording token. After joining, the code calls `record_ctrl->CanStartRawRecording()` on the meeting's recording controller. If the result is not `SDKERR_SUCCESS`, it prints "Need: host/co-host OR recording token" and stops without starting the recording.